Ending EFS for a customer means taking a company off Enterprise Frontier Safeguards (EFS), the Anthropic program that a platform can offer to the companies it serves. The work covers three kinds of action: moving the customer's traffic, removing the customer's eligibility mark, or deleting the customer's user profile. Removing the mark has a visible effect. Afterward, `programs.efs` on the user profile reads `null`, which is expected. The same `null` on a profile whose mark was never removed is a different case: a customer with no status.